`allowManagedMcpServersOnly` is a Boolean Claude Code setting with Managed scope that makes the managed MCP allowlist the only one that applies. When it is `true`, Claude Code reads `allowedMcpServers` from managed settings alone and ignores allowlists in user, project and local settings. With the default, `false`, allowlists from every settings scope merge. Users can still block servers through `deniedMcpServers` entries in their user settings.